`GET /v1/organizations/analytics/cost` is a cost report in the Claude apps gateway admin API, added in Claude Code 2.1.317. It reads past spend over a date range, either in total, per developer, per day or per IdP (identity provider) group. The group breakdown relies on a daily record of each developer's IdP groups, added in the same release. Gateways with `admin:` set keep that record for `admin.identity_retention_days`.

```
GET /v1/organizations/analytics/cost
```